**Four mistaken assumptions about Managed Agents memory stores**

Memory stores (beta) give Claude Managed Agents information that persists between sessions. Developers building admin tools on the memory API sometimes expect behavior that it doesn't have.

**"Moving a memory means deleting it and creating a copy."** A single update handles the move. `POST /v1/memory_stores/{memory_store_id}/memories/{memory_id}` modifies a memory by its ID, and a new `path` renames it. The same call can change `content`, alone or together with the path. In the Python SDK, with `mem` as the memory and `store` as its store:

```python
client.beta.memory_stores.memories.update(
    mem.id,
    memory_store_id=store.id,
    path="/archive/2026_q1_formatting.md",
)
```

**"There is no way to notice that someone wrote after I read."** An update can carry a `content_sha256` precondition. With it, the write goes through only if the stored content still hashes to the value you saw when reading. A mismatch means the content has changed, and the remedy is to read the memory again and retry from the current state.

**"Rollback has its own endpoint."** It doesn't. Each change leaves a memory version, an immutable snapshot, and rolling back is a two-part job: retrieve the version you want, then write its `content` back with update. For a memory that has since been deleted, the second part uses create (`POST /v1/memory_stores/{memory_store_id}/memories`), and it works only while that version is still retained.

**"History stays forever."** Past versions might be deleted after 30 days. Recent versions of a live memory are always kept, but anything beyond that needs its own copy. Exporting versions through the API is the way to preserve history for longer.